Cancelling only the advice, while letting the agent finish its turn, is possible in Claude Managed Agents (beta). The client targets the thread where the advisor model is working: it sends a `user.interrupt` event whose `session_thread_id` is that advisor thread's ID. The abandoned consultation is handled like one that failed by itself. In neither case does the turn fail, and the agent proceeds after seeing a generic notice. Leaving `session_thread_id` off would stop the whole session instead.